Enrollment link creation is something that has to be enabled for your organization on Claude Platform. Without it, `POST /v1/user_profiles/{id}/action_urls`, which creates the link to Anthropic's Verification Portal, answers with `404`. An unknown user profile ID produces the same status, so check the ID first. You can skip enrollment links altogether when creation isn't enabled for you, or when none of your end customers needs an Anthropic program through your platform.